The deployment image at a car-wash membership company still carries Terraform 1.9, installed long ago for the company's other infrastructure. A developer about to add Claude resources wonders whether the old release can stay.

It needs an upgrade first. The Anthropic Terraform provider (`anthropics/anthropic`, in beta) should be used with Terraform 1.11 or later, because write-only secrets need that version. Terraform 1.9 and 1.10 both fall short of it.

This minimum applies to Terraform itself and is separate from the provider's own version number, which the root module constrains in `required_providers` with a line such as `version = "~> 0.3.0"` (replaced with the newest minor version on the Terraform Registry). The developer rebuilds the image with Terraform 1.11 or newer and commits `.terraform.lock.hcl` along with the new configuration.